The memory tool in the Claude API has five commands besides `create`, and your code needs to carry out each one when Claude sends it:

- `view` returns the list of files in a folder, or the text of one file.
- `str_replace` replaces some text in a file.
- `insert` inserts text at a given line of a file.
- `delete` deletes a file or folder.
- `rename` renames or moves a file or folder.

Check the path in every command before touching a file, and check both paths for `rename`.